**Retrieve a Message Batch (Claude API)**

Retrieve a Message Batch is an endpoint of the Claude API, reached with `GET /v1/messages/batches/{message_batch_id}`. The `{message_batch_id}` segment of the path identifies which batch is being requested. The endpoint is idempotent, meaning that repeating the same call has no additional effect, and it can be used to poll for Message Batch completion. A Message Batch is a batch of Message creation requests sent to the API.

```
GET /v1/messages/batches/{message_batch_id}
```